**Keeping bypass within reach but switched off**

You may want Claude Code background sessions to begin in some other permission mode while still being able to switch one to `bypassPermissions`, the mode that acts without approval, later on. Agent view, a research preview, supports this by adding the mode to each dispatched session's `Shift+Tab` cycle and not starting any session in it. The bypass disclaimer is shown first and must be accepted. Open the view with `claude agents --allow-dangerously-skip-permissions`.